`ImageBlockParam::from_url`, `ImageBlockParam::from_base64` and `DocumentBlockParam::from_file_id` each build content for a Claude API message from a different source in the Anthropic Rust SDK (beta):

```rust
ImageBlockParam::from_url("https://example.com/photo.jpg")
ImageBlockParam::from_base64("iVBORw0KGgo=", Base64ImageSourceMediaType::Png)
DocumentBlockParam::from_file_id("file_abc123")
```

The first takes a web address, the second takes base64 data along with a media type, and the third takes the ID of an uploaded file. Bytes are the remaining option, so the SDK supports four sources in total for images and documents.